**Q: Claude for Outlook asks me every time it sends a Teams message through the Microsoft 365 connector, and the card has no "Always allow" button. Am I missing something?**

Nothing is missing. Certain actions in Claude for Outlook require approval on every use, so their cards leave out the "Always allow" button. Sending mail or Teams messages through the Microsoft 365 connector is one such action.

You can recognize this case by the card's wording: "This tool requires your approval each time it is used." A similar card that says "Your organization requires approval each time this tool is used" has a different cause. It appears on direct connections to Anthropic when your Claude organization's admins have removed the button.